Before spending a weekend on a patch, a freelance engineer wants to know whether her hand-written change to the Anthropic SDK for Ruby will survive, since she has heard that much of the library is produced by a program.

She heard correctly. CONTRIBUTING.md in anthropics/anthropic-sdk-ruby states that most of the SDK is generated code. Manual modifications are persisted between generations, so her patch would not be wiped out. The warning is that such modifications may result in merge conflicts between manual patches and changes from the generator.

Two directories are exempt, because the generator will never modify their contents: `lib/anthropic/helpers/` and `examples/`. If her change belongs in one of those, it will not be touched by the generator. Elsewhere in generated code, she should allow for possible conflicts.